For data on HIP-4 prediction and outcome markets, a Claude user has twelve listed tools that share one prefix:

```
hip4_cross_product_overlap
hip4_daily_volume
hip4_most_active
hip4_outcome
hip4_outcome_recent_trades
hip4_outcome_summary
hip4_outcomes
hip4_perp_position_context
hip4_questions
hip4_recent_settlements
hip4_top_traders
hip4_trader_outcomes
```

Note that `hip4_outcome` and `hip4_outcomes` are distinct names. All twelve come from Coinversa Pulse, the Claude marketplace plugin that provides read-only trading data from Hyperliquid.